**Q: Planning a standard tier and an economy tier for a Claude Sonnet 5 computer use product. Which image sizes make sense for each?**

For the standard tier, start at 1080p. Sending images at that resolution gave a good balance of performance and cost in Anthropic's internal computer use testing, which makes it a sensible default when Claude Sonnet 5 is operating a screen. For the economy tier, look at 720p or 1366×768. Both are lower-cost options that still deliver strong performance, and they are meant for workloads that are particularly sensitive to cost. Treat these as starting points rather than final values, and run your own tasks at each size before fixing the tiers, since the ideal settings depend on your use case.